**From org and project slugs to a probed vault credential**

Getting a scheduled Sentry triage agent ready takes several steps: saving the org and project slugs, which are not secret, in `sentry-config.json`; creating the agent, environment and vault with `ant apply`, recorded in `claude-lock.json`; and converting a browser grant into an `mcp_oauth` vault credential with `oauth_setup.py`, followed by an `mcp-oauth-validate` probe. One command in Anthropic's Sentry triage quickstart for Claude Managed Agents covers all of them: `./agents/setup.sh --org <slug> --project <slug>`. The guided setup around it is launched by `./start.sh`, which also installs or updates Claude Code's Sentry plugin.